**Code sessions in a Claude Desktop export zip file**

A Claude Desktop export zip file for Claude for Government includes the history of the Code sessions in your selected date range, archived sessions included. The sessions' folders are not in the file, so copy each folder to the new computer and trust it there before you import. A Code session that you started without choosing a folder doesn't move at all. Save any files you need from such sessions before you give up the old computer.